A website builder for small shops has Claude Sonnet 5.5 assemble pages over many steps. Midway, a florist must paste a booking-widget snippet into another service, character for character. Showing her a summary of the model's progress note won't do.

What fits is a tool for sending the user a message. It lets Claude Sonnet 5.5 deliver exact text partway through a long turn, such as a code snippet or a question it needs answered, whereas longer notes between tool calls come back as progress-update `thinking` blocks that show only a summary.

Two rules go with the tool. Tell the model to use it only for that kind of content. Also declare it in the first request of the session, not at the moment it is needed, so that the `tools` list (`Tools` in C# and Go) doesn't change later.